Claude in Amazon Bedrock (`bedrock-mantle`) is the AWS-operated way to use Claude, serving the Messages API at `/anthropic/v1/messages`. It is the offering to use when AWS must be the sole data processor. Claude Platform on AWS differs on this point: Anthropic operates it and acts as the data processor for inference inputs and outputs, while AWS processes billing and identity metadata.